Priya builds desktop software for a language school and has to add live lessons with sound, camera, text messages and shared slides. She expects to learn four separate ways of working.

The partner-built Zoom plugin in the GitHub repository anthropics/knowledge-work-plugins has a Windows Video SDK concept guide, "SDK Architecture Pattern", which says there is only one. According to the guide, every Zoom Video SDK feature follows a universal 3-step pattern:

1. Get a singleton, meaning the single object for what you need: the SDK, a helper, the session or a user.
2. Implement the delegate, `IZoomVideoSDKDelegate`, whose callbacks receive events.
3. Subscribe and use: call methods and receive events.

The guide calls the architecture "perfectly consistent" and states: "Once you understand this pattern, you can implement ANY feature." Priya can learn the steps on audio and repeat them for video, chat and screen share.